A junior front-end developer is writing the startup code for a video support button on an appliance maker's site. He has the pieces in hand, including login, opening the window and event handlers, but he does not know which comes first.

For a Zoom Contact Center integration, the Contact Center Web preflight runbook in the partner-built Zoom plugin (Anthropic's knowledge-work-plugins repository) gives four steps:

1. Initialize the SDK context early.
2. Get the channel service and register listeners or delegates before taking actions.
3. Authenticate or log in where required.
4. Start or fetch the channel UI and handle engagement status transitions.

The order matters because the same runbook traces missing events to a listener registered too late, and lists a missing init/listener sequence among the causes of a UI that does not open. He moves his handlers ahead of the login call.